**Authorship and contributions: Claude Code ROI Measurement Guide**

The Claude Code ROI Measurement Guide, in the GitHub repository anthropics/claude-code-monitoring-guide, was written by Kashyap Coimbatore Murali. Its README states that the guide, which deals with return on investment (ROI) for Claude Code, "is based on real-world implementation experience." Readers with additional insights or improvements are invited to create an issue or a PR (pull request).